**`disableWorkflows` and `enableWorkflows`**

Claude Code has two settings for dynamic workflows. `disableWorkflows` turns dynamic workflows off for everyone. `enableWorkflows` turns them on or off against your plan's default and is the key to use when the change is for yourself. Both have the scope `Any file`, so user, project, local, and managed settings all accept them.